# `mcpServers` and `memory` on `AgentDefinition` (Python Agent SDK)

`mcpServers` and `memory` are optional fields of `AgentDefinition`, which configures a subagent in the Python Agent SDK. `mcpServers` adds MCP servers to any that the agent inherits, and each entry is either a server name or an inline `{name: config}` dict. `memory` sets where the agent's memory comes from and accepts `"user"`, `"project"` or `"local"`.

```python
from claude_agent_sdk import AgentDefinition

agent = AgentDefinition(
    description="Reviews code changes",
    prompt="You are a code reviewer.",
    mcpServers=["my-server"],  # example server name
    memory="project",
)
```